A freelance web developer keeps her personal approvals in `.claude/settings.local.json`, a file she never commits, and copies it into each new client project. In a folder she has just cloned, her approved server still looks unapproved.

Claude Code does apply approvals for `.mcp.json` servers (project-scoped Model Context Protocol servers) from an untracked `.claude/settings.local.json`. It first runs git to check whether the file is tracked, though, and it runs that check only in a trusted folder. In a folder she has never trusted, Claude Code v2.1.207 and later waits for the trust dialog before applying the file's approvals. The fix is to run `claude` in the project folder and accept the workspace trust dialog.

One exception skips the wait: her own configuration home. That means her home directory, or a directory whose `.claude` she has set as `CLAUDE_CONFIG_DIR`.